**Q: A coworker mentioned the Claude Code Champion kit. I assumed it was some install bundle or a set of plugins. What's actually in it?**

It's a playbook you read. The Champion kit is meant for engineers who promote Claude Code inside their own organization, and it covers three things: what to share with colleagues, how to answer the questions they raise, and how to grow Claude Code adoption on your team. So if your goal is getting teammates to understand and start using Claude Code, that's the material it addresses. It lives on claude.dev at https://claude.dev/champion-kit/.